**Comparison: Three Meanings of "Price" in the Turbooffice Plugin**

A real estate professional who asks about money in TurboOffice may mean the cost of their account, the pricing of a deal or the value of a home. The Turbooffice plugin for Claude assigns these to three different skills.

| Skill | What is being priced | What the skill covers |
|---|---|---|
| account | The user's own TurboOffice account | The plan, the trial and what it costs, who pays for it, what is limited |
| agreement-terms | A deal | Its pricing plan, its commission, its fees |
| cma | A home | A price drawn from the sales around it |

The account skill is about the user's account and not about any deal. Beyond plan and cost, it covers unfinished setup, for instance a license, the AI assistant or association forms such as GAR.

With agreement-terms, the subject is a single deal. A listing or a buy deal can be moved to another pricing plan, and its commission or a fee can be adjusted. The skill also governs time, since it can make the listing or engagement period longer or shorter.

The cma skill answers the question of what a house should be listed at. It runs a CMA, the term for pricing a home from the sales around it, in response to a request like "run a CMA on 117 Terrace Dr".

The word "plan" appears in two of these areas. The account's plan sits with account, and a deal's pricing plan sits with agreement-terms.